Sailing times for a ferry company's passenger chatbot come through a tunnel whose proxy certificate is close to expiry. The developer's plan is to dig out the CA files and sign a replacement by hand, since repeating the original provisioning seems excessive.

The setup component for MCP tunnels on Claude Platform (research preview) has a subcommand for this narrow job. `setup renew-cert` issues a new server certificate signed by the CA already stored in the output destination, and it makes no API calls.

```bash
docker compose run --rm setup renew-cert --output dir:/path
```

`setup init` is the wider operation. It attaches to or creates a tunnel, generates a CA as well as a server certificate, registers the CA and retrieves the tunnel token. When the only thing running out is the server certificate, `renew-cert` fits. `--output` is required outside a Kubernetes pod.